"The numbers moved, but is the business fine?" is the question a recurring report tends to leave an owner with. In Anthropic's Small Business plugin, the answer comes from a snapshot covering the report's own period: the one thing needing attention, a watch list, pipeline, sales trend and cash. The `business-pulse` skill produces it, and it is meant as context rather than another report. Claude runs it as the second step of `report-pack`.